The owner of a print shop has years of customer records and one question: in what order does someone turn that pile into a description of who to pursue next?

The lead-finder skill in Anthropic's Small Business plugin answers with a five-step method for an Ideal Customer Profile, meaning a description of the business's best customers:

1. Pull every customer with revenue attached.
2. Rank by value, not by revenue alone.
3. Split the top and bottom quartile, that is, the top 25% and the bottom 25%.
4. Find what separates them.
5. State the profile in the owner's language.

The steps begin with paying customers because, according to the skill's guide, owners describe aspiration while the data describes reality. Each step feeds the next: the ranking produces the two groups, and the differences between those groups become the profile.